Fact-checking a long article takes many steps, and a newsroom's assistant does them with server tools. Now and then a check returns before any verdict appears. The developer's workaround is to throw the reply away and start the whole check again.

Look at `stop_reason` in the Claude Messages API response first. The value `pause_turn` means that a server-tool loop reached its iteration limit. The way forward is to send the assistant content back so that Claude continues. In Python, where `messages` and `tools` are those of the original request:

```python
if response.stop_reason == "pause_turn":
    messages.append({"role": "assistant", "content": response.content})
    response = client.messages.create(
        model="claude-opus-5-6",
        max_tokens=1024,
        messages=messages,
        tools=tools,
    )
```

This handling is for requests without Resumable Messages. A request that enables that beta feature follows the Resumable Messages steps for `pause_turn` instead.